**Same owner, same mode, then an updated certificate**

Ownership and mode have to match the original when a Docker Compose install of a Claude Enterprise MCP tunnel gets its lost files back. After that, the server certificate needs attention: the copy that came out of the backup may have expired, so it is updated before both containers are created again. This sequence is the "Restore a backup" procedure, meant for the case where all of `data/` is gone and a current backup of it exists.